**Postmortem: a "TTFT" target that two teams read differently**

*Summary.* A tutoring app built on the Claude API launched with a dashboard showing its TTFT target met. Students still reported a long blank pause before each answer. Nothing had regressed. The product team and the backend team had attached different meanings to one abbreviation.

*What each team meant.* "TTFT" stands for time to first token, and it is used in two ways. The backend team used the strict sense: the interval from sending the request until the response starts with a token of any kind, thinking included. The product team used it as many people do, for the first output after thinking. The clearer name for that second interval is time to first visible output.

*How the mismatch was found.* An engineer read the timing code and a sample of logs. The timer stopped on the very first token, which for these requests was thinking. Code or logs are where to look whenever someone quotes a TTFT figure.

*Why the gap was large.* Time to first visible output ends at the first thing a person or the application can use, which is either the first text or the start of a tool call. When the model thinks first, that moment arrives only after the thinking is done, so it can fall many seconds after TTFT.

*Rejected fix.* One proposal was to change how thinking is displayed. The visible output waits for thinking to finish whatever the display setting is, and a display setting can even delay the first text, so any such change has to be timed.

*Action items.* The dashboard now plots both intervals under their full names, and the student-facing target is written against time to first visible output.